The NVIDIA OpenShell gateway, the local service that creates sandboxes and keeps their policies and logs, can overrule a sandbox's `policy.yaml` in two ways. A global policy replaces the policy of every sandbox. Automatic approval adds rules that OpenShell drafts from blocked connections. Both are off by default. The README of the anthropics/claude-quickstarts OpenShell demo for Claude Managed Agents lists this among the limits of the policy file.